**Failing over from the Claude API to Claude Platform on AWS**

Failover logic that moves a refused request from the Claude API to Claude Platform on AWS can't bring the refusal's credit token along. Both platforms support the fallback credit beta (`fallback-credit-2026-07-01`), yet a token is redeemed only where it was issued. The developer picks between retrying on the Claude API with the token and retrying on the new platform without it. Presenting the token on the wrong one returns a 400 `invalid_request_error` with the text `fallback_credit_token: was issued on a different platform`.